**Q: First Claude request from a fresh install using App Attest: what happens under the hood? And who refreshes the token?**

Three steps run the first time your iOS or macOS app uses Claude on a device:

1. The app asks Anthropic for a challenge.
2. It attests the device with Apple's `DCAppAttestService`.
3. It trades the verified attestation for an access token to the Claude API.

The Claude for Foundation Models Swift package carries out all three automatically. It also handles the refresh: tokens expire after 1 hour, and the package requests new ones as they do. You write no attestation code yourself. The package is in beta, needs the OS 27 betas, and its APIs might change before the beta ends.